The "Link your Claude organization" button is the button that Anthropic supplies for OAuth apps that use Linked billing on Claude Platform. Linked billing lets an app bill Claude API requests to a customer's own Claude organization once that customer has approved the app. Anthropic specifies the button's HTML, CSS, colors, and logo on the OAuth apps buttons page at https://platform.claude.com/docs/en/manage-claude/oauth-apps/buttons#linked-billing. Linked billing is in beta on the Claude API and is part of Claude Platform OAuth, a Beta Service whose endpoints, parameters, and behavior can change during the beta.